To fix one part of a figure before publication, a researcher can click that part and describe the change to Claude. To look more closely at cell types, gene expression or proteins, the researcher can open interactive viewers. Both are features of Claude Science, the beta set of tools for scientific research that users on Pro, Max, Ultra, Team and Enterprise plans turn on in Claude.